Museum educators draft interactive quizzes and handouts in claude.ai, then tidy their chat history afterwards. A gallery page that showcases their work fetches each item on demand, and items keep vanishing with 404s such as:

```text
Artifact version not found: 'claude_artifact_version_01KmNpQrSt3UvWxYz5AbCdEfG'
```

The developer had assumed that these outputs outlived the conversation. In the Claude Compliance API, a 404 `not_found_error` for an artifact version (`claude_artifact_version_...`) or a tool-generated file (`claude_gen_file_...`) means that the ID matches nothing readable. Both kinds of content are usually deleted with the chat in which they were created, with some exceptions, and a user deleting the chat in claude.ai counts.

To confirm, look up the originating chat with Get chat messages. If its `deleted_at` is populated, or a `claude_chat_deleted` activity names it, the content is gone and the gallery should drop the ID.